**Q: I built a leaderboard of Claude model and effort pairs, one eval pass each, sorted by score. The top two are close. Do I pick first place?**

Not on that evidence. With one pass per pair, a small gap says nothing about which is better, because sampling alone can move a score by several points. One recorded small-set eval swung about 8 points, with ±6 across repeats. What a single pass does tell you is whether each pair cleared your quality floor, the minimum score you will accept. Swap the rank column for a pass/fail column, and measure the noise on your own eval with repeat runs, since its spread may differ from that example.